An outside vendor runs the decrypting web gateway for a chain of garden centers. Before routing the link between Claude and the pricing tools through it, a developer asks what the gateway could actually do with full visibility.

For an MCP tunnel in Claude Enterprise, a forward proxy that intercepts TLS can either exempt the tunnel client or inspect all connections. Inspecting everything has a cost: the forward proxy can read both tokens, connect and setup, and it can send its own requests to the company's MCP servers.

That choice also adds requirements for `elm.relay.anthropic.com` and `maple.relay.anthropic.com`. The proxy must allow the WebSocket upgrade over HTTP/1.1, pass `Authorization` and `X-Relay-*` headers unchanged, allow binary messages of up to 128 KiB, and forward binary messages, pings and pongs without added delay. The alternative is to exempt those two hostnames for the stack's egress addresses only.